**Normalizing a tabular review: the column-by-column pass**

The `/tabular-review` skill in the corporate-legal plugin (GitHub repository anthropics/claude-for-legal) builds a table with one row per document and one column per data point. It assigns one sub-agent to each document, in parallel, a stage the skill calls the fan-out. Step 4, "Normalize," follows: Claude reads the entire table one column at a time. The skill describes this as the pass that catches the failure mode of every tabular review tool, which is the same clause being interpreted inconsistently across documents.

What Claude checks depends on the column's type.

A `classify` column has a fixed list of options, such as `silent`, `consent_required` or `freely_assignable` for an assignment clause. Every cell whose state is `answered` must hold a value from that list. A value outside the list is either re-classified or moved to `needs_review`, the state meaning that a human must make the call.

Claude also looks at how the answers in a `classify` column cluster. The skill illustrates this with two distributions. If 180 documents say `consent_required` and 20 say `consent_not_unreasonably_withheld`, the split is probably real. If 195 say `consent_required` and 5 say `freely_assignable`, those 5 need a look, since they are either genuinely different or misclassified.

Columns of type `date`, `duration` and `currency` get two checks. Formats are examined for consistency and normalized. Implausible values are flagged as `needs_review`, and the skill's examples are a 99-year term and a $1 cap.